**For page two of `/v1/organizations/analytics/usage`, can I send only the `next_page` token and drop the filters?**

Keep them. When you page the beta Usage and Cost Analytics endpoints by hand with curl, each follow-up repeats the request with the same parameters and adds `page=<next_page>`, using the `next_page` value from the previous response. Continue while `has_more` is true.

```bash
curl --globoff \
  "https://api.anthropic.com/v1/organizations/analytics/usage?starting_at=$START&ending_at=$END&group_by[]=api_key_id&page=$NEXT_PAGE" \
  -H "x-api-key: $ANTHROPIC_API_KEY" \
  -H "anthropic-beta: analytics-usage-cost-2026-08-24"
```

The example uses a Console organization's Admin API key. If any page returns HTTP 410, the cursor expired because the data refreshed, and the read has to start over from the first page. The same procedure applies to `/v1/organizations/analytics/cost`.